Priya has just taken over a museum's website from a colleague who left few notes. She wants its privacy policy to describe what really runs on the site, but she isn't sure which outside tools were added over the years.

According to the listing for the iubenda plugin for Claude, iubenda's privacy policy generator builds a policy from the services that a site actually uses. There are two ways to supply them. Priya can add services from iubenda's catalog, which holds thousands of them. She can also run the cookie scanner, which finds the trackers and third-party services on the live site, and then add what it finds to the policy. Since her records are thin, she asks Claude to scan the live site and afterward adds the findings to the museum's policy.